**Questions from the budget owner about Resumable Messages**

*What are we adopting?* Resumable Messages lets a long Claude response pause and finish in a later request, using a resumption token that the API returns at the pause.

*Is it generally available?* No, it is in beta. A request opts in with the header `anthropic-beta: resumption-2026-10-08` and a `resumption` parameter of type `enabled`.

*Which terms apply?* The feature is provided under our agreement with Anthropic, such as the Commercial Terms of Service, together with the Beta Services section of the Service Specific Terms.

*Engineering says the SDK returns one response. Is that one billed request?* Not when the turn paused. With automatic resuming, the Anthropic SDK merges the output of all the requests into a single response, and its stream doesn't repeat what was sent before a pause. The API still bills every request behind that response.

*How many requests might one turn take?* It depends on the size of the output. A resuming request can pause just as the first one did, so a turn whose output is large compared to `max_tokens` or the server timeout can need several. The SDK helper takes a limit on resuming requests per turn.

*Does it tie us to one cloud?* The beta is offered on the Claude API, Amazon Bedrock, Claude Platform on AWS, Microsoft Foundry, and Claude Models on Google Cloud, both Anthropic managed and Google managed. Amazon Bedrock has two restrictions: AWS GovCloud is excluded, and on Amazon Bedrock (bedrock-runtime) the feature works through InvokeModel only, not Converse.